**An MCP server prompt compared with a one-line request**

A Model Context Protocol (MCP) server prompt is a pre-written instruction template, and it can improve on a request that already works. Asking Claude "Convert report.pdf to markdown" would work fine. A thoroughly tested, detailed server prompt for the same job covers edge cases and gives specific formatting instructions, so it will probably produce much better results than the short version.